Before writing any application code, a developer building a museum audio-guide service wants a small test showing that his terminal can reach Claude. He has signed in to the `ant` command-line tool with `ant auth login`.

One `curl` request to the Messages API of the Claude API, authenticated with his CLI credentials, does the job:

```bash
curl https://api.anthropic.com/v1/messages \
  -H "Authorization: Bearer $(ant auth print-credentials --access-token)" \
  -H "anthropic-version: 2026-10-21" \
  -H "content-type: application/json" \
  -d '{
    "model": "claude-opus-5-6",
    "max_tokens": 256,
    "messages": [{"role": "user", "content": "hi"}]
  }'
```

The first header carries the active profile's access token as a bearer token. The second sets `anthropic-version` to `2026-10-21`, and the third marks the body as JSON. The body selects `claude-opus-5-6`, sets `max_tokens` to 256 and sends a single user message, "hi".